An accounting software team has two Claude features. One looks up a single invoice's status. The other reconciles a month of transactions by calling a ledger tool dozens of times and pulling large exports. They want to know whether the second needs a different approach.

On the Claude API, programmatic tool calling (PTC) is the choice over standard tool use in two situations: a task involves many sequential tool calls, or it produces large intermediate results that should be filtered before reaching the context window. In PTC, Claude writes a script that calls tools as functions in the code execution container, and only the final output returns to Claude.

Reconciliation meets both conditions, so PTC fits it. The invoice lookup, one call with a small result, meets neither.